**Which ID does the managed settings configuration call need?**

*I'm trying to fetch the Claude Code managed settings configuration with the Anthropic Python SDK. I figured `retrieve` wants an organization ID or a settings ID, like most retrieve calls. Which one do I pass?*

Neither. This `retrieve` takes no arguments at all, and its path has no ID in it:

```python
configuration = client.beta.organization.claude_code.managed_settings.configuration
current = configuration.retrieve()
updated = configuration.update(**params)
```

The first call is GET /v1/organizations/claude_code/managed_settings/configuration. The second, `update`, sends POST to that same path and accepts keyword parameters without a positional ID. Both methods return a `BetaClaudeCodeManagedSettingsConfiguration`. The resource is part of the beta namespace, which is why the chain starts with `client.beta`.